# Meeting Bots in the Zoom Plugin: What They Are and How They Are Built

The partner-built Zoom plugin in the anthropics/knowledge-work-plugins repository is a Claude plugin for planning, building and debugging Zoom integrations. One of its use-case guides covers meeting bots. It defines a meeting bot as a headless application that enters a Zoom meeting as a participant in order to do a job there. The jobs it names are recording, transcription, real-time AI processing such as sentiment analysis or summarization, and automated interactions.

The architecture has three parts. The first is the Zoom meeting itself. The second is the bot, a Linux program running the Zoom Meeting SDK, which communicates with the meeting in both directions and takes in raw audio and raw video. The third is an AI pipeline, which receives that media from the bot and performs transcription and analysis.

Linux is the recommended platform, and the guide's reason is that it is headless and server-side. A bot on Windows or macOS is described as possible but not typical.

Four of the plugin's skills contribute to a build:

- **meeting-sdk/linux** handles the flow by which a visible bot joins, along with raw recording and access to raw media.
- **zoom-rest-api** looks up meetings, retrieves the OBF and ZAK tokens used when joining, and optionally handles cloud-recording settings.
- **zoom-webhooks** is optional and matters when you want to download a Zoom-managed cloud recording once the meeting is over.
- **zoom-rtms** is listed as an alternative approach for cases that need invisible media access.